A cybersecurity consultancy's managing partner has two ideas for next quarter: live online sessions that show the product, or a regular audio show. He asks his two-person team which would be easier.

According to the Channel Selection Guide in the campaign-plan skill of Anthropic's marketing plugin, neither is light work. Webinars and podcasts are the two owned channels it rates as high effort, so the choice turns on purpose.

Webinars are best for education, lead generation and product demos, and their typical metrics are registrations, attendance and pipeline. A podcast is best for thought leadership and brand awareness, and it is typically measured by downloads and subscriber growth.

If the partner wants leads and a way to demonstrate the product, the guide points to webinars. If he wants the firm to be better known for its thinking, it points to the podcast.